A not-found reply for an MCP task does not prove that the task never existed. Under SEP-1686, the Model Context Protocol Tasks proposal created 2025-10-20 and kept as a record of the `2025-11-25` specification's experimental tasks feature, the receiver storing a task has no duty to retain its metadata forever. After purging an expired task, it remains compliant by returning "Failed to retrieve task: Task not found". An expired task can also produce the more specific "Failed to retrieve task: Task has expired". Either message arrives with JSON-RPC error code `-32602` (Invalid params).